**Predict the behavior: a TypeScript browser agent, paused at three points**

Read this program, which uses the browser toolset in Anthropic's TypeScript SDK, and answer before checking. The browser and computer toolset classes are in beta, in the TypeScript and Python SDKs, and the developer supplies the browser or desktop. `ExampleBrowser` and its package are made-up stand-ins for a real provider's driver, the object that operates the browser.

```typescript
import Anthropic from "@anthropic-ai/sdk";
import { ExampleBrowser } from "example-browser-provider"; // made-up provider

const client = new Anthropic();
const browser = new ExampleBrowser();
try {
  const runner = client.beta.messages.toolRunner({
    model: "claude-opus-5-6",
    max_tokens: 1024,
    tools: [browser], // A
    messages: [{ role: "user", content: "Open example.com and summarize it." }]
  });
  for await (const message of runner) { // B
    console.log(message);
  }
  // C
} finally {
  await browser.close();
}
```

**At A: what kind of value belongs in the array?**
The driver instance itself. Python code does the same thing with `tools=[browser]` in `client.beta.messages.tool_runner(...)`.

**At B: which code carries the task from turn to turn?**
The tool runner, which runs the agentic loop. The program gave it `model`, `max_tokens`, `tools` and `messages`, and now only iterates over the messages that it yields.

**At C: the loop has ended. Has the runner closed the toolset?**
No. The runner never closes it.

**Could a second `toolRunner` call at C pass `browser` again?**
Yes. Because the runner leaves it open, one instance can serve several runs.

**What is lost if the `finally` block is deleted?**
The program's only call to `browser.close()`. Closing the toolset once the work is done is the developer's responsibility. A Python version handles this by opening the driver in a `with` block.